**Gallery View and screen sharing on a Mac with Safari**

Three requirements must all be met before a 25-video Gallery View works in Safari: version 17.0 or later of the browser, macOS Sonoma, and SDK v2.18.0 or later. For sending a screen share, the answer depends on the view in use. Component View supports it, and Client View supports it only on Safari 17+ running on macOS 14 Sonoma+. These Safari-specific rules apply to the Zoom Meeting SDK for Web and are listed in the Zoom plugin's browser support reference, part of a partner-built plugin for Claude.